`allow_mcp_servers` has the most spellings among the networking fields of a Claude Managed Agents (beta) environment: `allowMcpServers` in Java, `allowMCPServers` in PHP, `AllowMcpServers` in C# and `AllowMCPServers` in Go. Its two neighbors vary less. `allowed_hosts` appears as `allowedHosts` in Java and PHP and as `AllowedHosts` in C# and Go. `allow_package_managers` appears as `allowPackageManagers` in Java and PHP and as `AllowPackageManagers` in C# and Go.